**Q: I know removing a budget from a session is permanent. So if I clear the one on my deployment for a while, am I stuck without it?**

You aren't. The one-way rule in Claude Managed Agents (beta) applies to sessions: a session whose budget was removed can't be given a new one. A deployment's budget, the spend cap copied onto each session it starts, can be cleared and set again later.

Clear it by passing `"budget": null` for the deployment. The spelling by language:

| Language | Form |
| --- | --- |
| Python | `budget=None` |
| TypeScript | `budget: null` |
| Ruby | `budget: nil` |
| Java | `.budget(Optional.empty())` |
| C# | `Budget = null` |
| CLI | `--budget null` |

To restore the cap, update the deployment with a `budget` object again. It takes effect for sessions started afterward.